**Q: I look after the AWS side of our Claude Tag setup. Does Claude sign in to the role on every request? And is it a problem that one agent seems to have more than one session going?**

Neither is the case. With Claude Tag's federated agent access, an AWS role session lasts 1 hour, and Claude can reuse that session's credentials for the same agent until shortly before they expire, so a request doesn't always mean a new sign-in. Overlap is expected too: an agent can have several role sessions at the same time.

One situation brings on an earlier sign-in. If AWS keeps answering requests with 403, Claude signs in again within about five minutes. That timing is current behavior and may change.